# Runbook: a teardown on Amazon Bedrock won't finish

**Scope:** the Anthropic Terraform provider with `platform = "bedrock"`, which manages Claude Managed Agents on Amazon Bedrock.

**Alert:** a cleanup job that deletes resources exits with `Cannot tell whether the resource exists`. Runs that only read a resource can stop with the same message.

**Current condition:** the resource is still recorded in Terraform state. Leave the state as it is while you investigate.

**Step 1: open the provider block.**

```hcl
provider "anthropic" {
  platform       = "bedrock"
  aws_region     = "us-east-1"
  aws_account_id = "123456789012"
  workspace_id   = "proj_01AbCdEf23GhIj"
}
```

**Step 2: test the region.** One cause of the error is that the AWS account doesn't have Claude Managed Agents in `aws_region`. This argument is required, as is `aws_account_id`, and on Bedrock it has to be one of the regions where Claude Managed Agents is available. Be suspicious of a value copied from a Claude Platform on AWS block (`platform = "aws"`), because there `aws_region` follows a different rule and holds the workspace's region.

**Step 3: test the project.** The other cause is that the Amazon Bedrock project named in `workspace_id` doesn't exist. The provider makes no check that the project exists, and it can't supply a missing one: it creates neither Bedrock projects nor IAM roles.

**Step 4: rerun.** After checking both arguments and fixing whichever was wrong, run the failed command a second time.

**Step 5: last resort.** `terraform state rm` is appropriate only if the resource is actually gone. The error by itself doesn't establish that.